**Q: In the Claude Platform's beta Messages API, an MCP tool's description can be left off, right? I think only the name and schema are required.**

Yes. `BetaMCPTool` represents a tool as an MCP (Model Context Protocol) server lists it, and it has three fields. `name` is a string giving the tool's name on that server, `input_schema` is a `map[unknown]` holding its input schema, and `description` is an optional string. Only `description` is marked optional, so this object without one fits the type:

```json
{
  "name": "lookup_order",
  "input_schema": { "type": "object" }
}
```

A related type, `BetaMCPToolParam`, is documented with the same wording: "A tool as an MCP server lists it: its name on that server, its description, and its input schema."